Priya maintains a payments library and uses Claude Code all day. When she asks it to rename a variable, she wants a quick answer. When she asks it to untangle a race condition, she wants it to slow down and think. She has been typing "please be brief" or "please think carefully" at the top of each message.

Claude Code gives her two direct controls over how much Claude reasons before it responds: the effort level and the extended thinking settings. Effort levels control adaptive reasoning, which lets the model decide, on each step, whether to think at all and how much, based on how complex the task is. Priya can run `/effort` in her session to pick a level, provided her model supports effort.